A father comes in wanting more time with his two children after a separation, and the student interviewing him has only handled debt matters before. If the clinic has provided no template of its own, the client-intake skill in Anthropic's legal-clinic plugin (anthropics/claude-for-legal), run as `/legal-clinic:client-intake`, gives her a default family intake.

It covers the relationship and what is at issue (custody, support, divorce, protection), then the children involved, with their ages and current arrangement. It also asks about existing court orders and, under timeline urgency, any hearings scheduled. Safety is on the list as well: any violence, threats or fear. The skill says to handle that topic carefully and ties it to the cross-area flags, its cues for issues outside the intake's area, where a partner's threatening behavior flags domestic violence, family law or a protective order.